At a plumbing company, the office manager wants a screen showing every missed-call message left across the whole business. Her nephew built a version that lists one user's messages, and he wonders whether the permission he chose will carry over.

The granular scopes reference in the Zoom plugin, a partner-built Claude plugin in Anthropic's knowledge-work-plugins repository, answers this. It maps Zoom API endpoints to OAuth scopes, the permission strings an app requests. The Zoom Phone endpoint "Get user's voicemails" accepts any of these:

```
phone:read:list_voicemails
phone:read:list_voicemails:admin
phone:read:list_voicemails:master
```

"Get account voicemails" is listed with only two of them, `phone:read:list_voicemails:admin` and `phone:read:list_voicemails:master`. No unsuffixed scope appears for it. If his app holds only the plain `phone:read:list_voicemails`, he needs the `:admin` or `:master` form for the account endpoint.